# Questions administrators ask about `allowedEgressHosts` in Claude Desktop on 3P

`allowedEgressHosts` is the egress allowlist of Claude Desktop on third-party (3P). These answers mainly concern Code sessions.

**How do I make Claude ask before every web fetch?**
Use `builtinToolPolicy` and give `WebFetch` the value `"ask"`. Every fetch in Code then requires approval, and so does every fetch in the Claude tab.

**Does the list restrict a local MCP server?**
No. Local (stdio) MCP servers run outside Claude Code's sandbox, as do Claude Code mods and hooks that run a command. All three can connect to any host that your network permits.

**Does it restrict MCP Apps?**
Yes. When one of the session's own MCP servers returns a widget, Claude Desktop applies the list to it. The widget can load from a public website only if the widget names that site and you list it.

**Why does pull request status work when GitHub and GitLab aren't listed?**
Claude Desktop reads that status with the user's own `gh` and `glab` sign-ins, and the list doesn't limit those reads. Set `disableNonessentialServices` to `true` to stop the reads for GitLab and Gerrit.

**What does "None, except plugins’ hosts" mean?**
The in-app configuration window shows this label for **Allowed egress hosts** after you remove the last host. Before Claude Desktop 19.9903.0, the label is **Allow none**. The list is then empty, and the only allowed hosts are those that a plugin declares for its command-line tool in the sandbox of Claude's virtual machine.